**Stopping an outcome midway in Claude Managed Agents**

Wrong goal sent. How do I halt it and begin another? Grading hasn't even started.

**Answer:** Send a `user.interrupt` event. In Claude Managed Agents (beta), this pauses work on the active outcome (the rubric-graded target the agent is pursuing), and the `span.outcome_evaluation_end` event arrives with `result` set to `interrupted`. You can then start a new outcome.

The end event fires even when the grader never got going. If no `span.outcome_evaluation_start` event came before your interrupt, the end event's `outcome_evaluation_start_id` is an empty string, so code that pairs end events with start events has to handle that value.